# Porting guide: one Compliance API client, two credential models

A client written for key-based access to Anthropic's Compliance API needs changes before it runs against Claude Platform on AWS or Claude Models on Google Cloud (Anthropic managed). The difference affects both how it authenticates and how it explains failures.

## Key-based deployments

The key goes in the `x-api-key` header:

```text
GET /v1/compliance/activities
x-api-key: sk-ant-api01-...
```

Two prefixes are accepted: `sk-ant-api01-` for a Compliance Access Key and `sk-ant-admin01-` for a Console Admin API key. Diagnosis of a failure runs in this order:

1. **Bare 404 `Not found`:** verify the header name and the key prefix.
2. **Header and prefix correct, one path failing:** look the path up in the Compliance API reference. A nonexistent route cannot be told apart from an unauthenticated request by status, type or message.
3. **401 Unauthorized:** on every endpoint, this is what a key of either accepted type receives when it does not authenticate. On `GET /v1/compliance/organizations/{organization_id}/settings` and `GET /v1/compliance/organizations/{organization_id}/security_posture`, a 401 has a wider meaning, since a missing or wrong-type key also produces it there.

## AWS and Google Cloud (Anthropic managed) deployments

On these two platforms, Compliance API requests authenticate with the platform's credentials instead of an API key. When a bare 404 `Not found` appears, the remedy is to use those credentials.

## What to change

Make the credential type a per-deployment setting. Any startup check that insists on an `sk-ant-api01-` or `sk-ant-admin01-` prefix belongs only in the key-based configuration, and the error hint shown to operators on AWS or Google Cloud should point to platform credentials.